Three regional teams at a language-learning company each bought Claude through a different cloud: Amazon Bedrock (bedrock-runtime), Claude Models on Google Cloud (Google managed), and Microsoft Foundry (hosted on Anthropic). They share one conversation-practice codebase, and an engineer has started drafting three separate model allowlists for lessons that build on Claude's earlier reasoning.

One allowlist is enough. Preserved thinking, which determines whether a model can use thinking blocks sent back from prior turns, is available in the Messages API on all three platforms for the same nine models: Claude Fable 5.2, Claude Mythos 5.2, Claude Fable 5.1, Claude Mythos 5.1, Claude Opus 5.6, Claude Opus 5.5, Claude Sonnet 5.6, Claude Sonnet 5.5, and Claude Haiku 5.5.

The list doesn't carry over to the similarly named Amazon Bedrock or Microsoft Foundry (hosted on Azure), which have four models each. None of the three platforms lists the feature for Managed Agents.